`examples/run1-toml/audit-notes.md` is a file in Anthropic's GitHub repository anthropics/code-migration-kit-with-claude-code. It is a preserved run artifact from the kit's first dogfood run, in which the Python library toml 0.10.2 was migrated to TypeScript. Headed "Inventory audit notes (skeptic round 1)", the file records that round of an audit of the migration's inventory rows. Like the other files in `examples/run1-toml`, it is a record of the run and not a runnable demo.